Consider a Claude agent that makes a model call, runs a tool, and then makes a second model call to write its answer. A stopwatch started at the beginning of that task and stopped only when the whole task is done covers both model calls and the tool run. The `/claude-api latency-optimize` workflow names this metric time to last token, or TTLT.